Siobhan, a freelance designer, has four banner files to check before delivery. Her client Walt has about 200 assets and wants them rechecked regularly. Both wonder whether the place they ask changes how well Claude sees fine print.

It does not. High-resolution image reading is a property of the Claude Opus 5.5 model, so a claude.ai chat with Opus 5.5 selected gives the same reading quality on a handful of uploads. Siobhan can upload her four banners there with the guidelines.

Walt's job calls for Claude Cowork, which makes the work practical at folder scale. It gives the model the entire folder, with assets and reference documents together, and the working context to process all 200 files in one task. It also lets him schedule the audit. He points a Claude Cowork project at the folder that holds everything.